A context length of 16000 paired with 1536-dimensional vectors identifies `voyage-code-2`, while a context length of 4000 paired with 1024-dimensional vectors identifies `voyage-2`. These numbers come from the table of available models in the Claude Cookbooks embeddings guide, which presents the pair as the text embedding models recommended by Voyage AI, the provider that Anthropic partnered with for embeddings.